Samir works in a game repository whose build only functions from one checked-out folder. When he sends Claude Code work to the background, he wants the edits made in that folder, because a separate worktree is of no use to his build.

Claude Code 2.1.143 (May 15, 2026) added a setting for repositories where worktrees are impractical:

```
worktree.bgIsolation: "none"
```

With `worktree.bgIsolation` set to `"none"`, background sessions edit the working copy directly, without going through `EnterWorktree`.

The setting fits Samir's case because his repository cannot sensibly use worktrees. He should keep in mind what it means in practice: the background session's changes land in the same working copy that he has open, since the worktree isolation is what the value `"none"` turns off.